# Project tracking with Claude Tag in Slack

Claude Tag lets a team address Claude inside a Slack channel by writing `@Claude` in a message. One of its uses is project tracking for anyone who runs a project from a channel. Claude pulls status, posts project digests that nobody has to compile by hand, and follows contracts, design reviews and pull requests until they close. Team members then get updates without asking for them.

## The mechanism

A tracking request is an ordinary Slack message. The user pastes a prompt into the project channel, and Claude reads the channel's history along with any trackers connected to that channel. Progress and the final result are posted in the thread of that message.

## Three kinds of result

The wording of the prompt decides what comes back:

1. **A one-time status digest**, which answers a question about where a project stands.
2. **A scheduled daily digest**, which repeats on the schedule that the prompt names.
3. **A follow-up on an approval**, which keeps running until the approval lands.

## What a digest is built from

Channel history is the base material. An issue-tracking connection, such as Linear, Jira or Asana, is optional, and it adds tracker state to digests. A channel without one still gets digests, but they draw on channel history only. A team that records most of its progress in an issue tracker therefore gains that state in its digests by connecting the tracker, while a team that discusses its work in the channel can begin without that connection.